**What an omitted field means in a `multiagent_20261001` block (Claude Managed Agents, beta)**

A coordinator is an agent that delegates to others, and its `multiagent` block describes how. Consider a short block written to route log reading to one inexpensive worker:

```python
multiagent={
    "type": "multiagent_20261001",
    "subagents": {"type": "enabled", "predefined_agents": [log_reader.id]},
}
```

The type has a member for each job: `subagents` for the delegation roster, `workflows` for dynamic workflow runs (work with many pieces), and `advisor` for an advisor, which never appears on the roster. Two things left unsaid above are switched on.

**No `inline_agents`.** The coordinator may still define agents of its own and delegate to them. These inline agents use the coordinator's model and every tool it has, which defeats the purpose of listing a cheap, narrow worker.

**No `workflows`.** Dynamic workflows remain active. Only `{"type": "disabled"}` turns them off.

The usual fix is to state `{"type": "enabled"}` for workflows, add a `system` prompt line that says when to start a run, and shut off inline agents under both members:

```python
multiagent={
    "type": "multiagent_20261001",
    "subagents": {"type": "enabled", "predefined_agents": [log_reader.id],
                  "inline_agents": {"type": "disabled"}},
    "workflows": {"type": "enabled", "predefined_agents": [log_reader.id],
                  "inline_agents": {"type": "disabled"}},
}
```

The worker is listed twice because `workflows.predefined_agents` names the workers that runs use. Disabling inline agents under `subagents` alone does not cover workflow runs.

When workflows are unwanted, or the agent's cost has to be kept down, write `"workflows": {"type": "disabled"}` instead. Amazon Bedrock accepts only the older `coordinator` type, so these blocks apply on other platforms.